Letting someone set up Claude Tag for specific Slack channels, while organization and workspace settings stay read-only to them and workspace pairing stays out of reach, is what the Enterprise channel manager role does. Within an assigned channel, that person controls the channel's instructions and default model. A bundle they create for the channel is only partly theirs to edit: connections and plugins are open, while the bundle's repositories, domains, and instructions are not. Repository edits go through the channel's `Configure` page and are limited to repositories where the manager's own GitHub account is an admin.